**`served_version_id` as a request field**

Sent in the body of a Plugins API update, `served_version_id` names the plugin version that members of a Claude Enterprise organization are served. A release pipeline uses one request shape in both directions: the new build's ID promotes it, and an older version's ID rolls back. The call needs an Enterprise Admin API key, and it accepts the `write:plugins` scope.

```http
POST /v1/organizations/plugins/{plugin_id}

{"served_version_id": "<the new version's ID>"}
```

Version IDs carry the `pluginver_` prefix.